`/phone/roles` in the Zoom Phone API accepts GET and POST. GET lists phone roles (`ListPhoneRoles`), and POST duplicates a phone role (`DuplicatePhoneRole`). A single role lives at `/phone/roles/{roleId}`, where GET returns role information (`getRoleInformation`), PATCH updates the role (`UpdatePhoneRole`) and DELETE deletes it (`DeletePhoneRole`). The Zoom plugin in Anthropic's knowledge-work-plugins repository documents these endpoints under the Phone Roles tag of its Phone reference.